**Decision guide: choosing a skill in the Wealthbox plugin for Claude**

The Wealthbox plugin in the Claude marketplace contains skills, which are named advisor workflows for Wealthbox CRM. This guide matches four situations to the skill that the plugin's listing describes for each.

**Has a client asked for something?** Choose `manage-client-service-request`. It takes the client's request and converts it into a tracked Wealthbox service process with multiple steps. The complete client relationship informs that process.

**Is a meeting coming up?** Choose `prepare-client-meeting`. The result is a briefing that the listing calls "concise, decision-ready", built by synthesizing the complete client relationship across connected systems. It applies to upcoming meetings with prospects as well as with clients.

**Has something changed externally?** Choose `identify-clients-affected-by-change`. This skill reads the external change and determines two things: which Wealthbox clients or prospects are likely to be affected, and what follow-up should occur.

**Does a recommendation need to be written up?** Choose `document-recommendation-suitability`. Working from interaction evidence and current financial data, it assembles a complete record with five parts:

1. the client context
2. the recommendation
3. the targeted risk
4. the supporting rationale
5. the resulting work

The needed output also points to the skill. A tracked process comes from the service request skill, a briefing from the meeting skill, a determination of who is likely affected from the change skill, and a record from the suitability skill.